**Per-action config overrides for the Claude browser toolset**

Config overrides for browser actions in the Claude Messages API are defined action by action, with a separate object type for each. The object names follow the action names: overrides for the element search `find`, the form-setting action `form_input`, the text extraction action `get_page_text` and the key-holding action `hold_key` each have their own type. Four of these pairings, which are not the full set, are listed here:

```
find            BrowserFindConfig
form_input      BrowserFormInputConfig
get_page_text   BrowserGetPageTextConfig
hold_key        BrowserHoldKeyConfig
```